`read_doc_contents` is an example document-reading tool on a Python MCP (Model Context Protocol) server, and it illustrates a basic test in the MCP Inspector, the Python MCP SDK's browser-based debugger. The developer selects `read_doc_contents`, enters a document ID such as "deposition.md", and clicks "Execute Tool" in version 2. In version 1 the same button was labeled "Run Tool".